**Troubleshooting: Claude replies only that the legacy bot is retired**

*Symptom.* Someone mentions Claude in a Slack channel and gets a notice that the legacy bot is retired instead of an answer. The workspace is paired for Claude Tag, the product for Team and Enterprise plans in which Claude works in Slack channels with its own accounts in your tools.

*Cause.* The channel is still set to Legacy, the earlier Claude in Slack. Legacy no longer answers in the channels of a paired workspace. The setting may be on the channel itself, or the channel may inherit it from a scope above. Scopes are the levels of the Claude Tag admin console: the organization-wide Slack page, each workspace, and each channel.

*Fix.* Open the Advanced tab and set `Claude Tag version` to `New` on the channel, or on the scope it inherits from. That parent is either its workspace or the Slack page, which the earlier admin page calls `Default Slack access`. The setting offers `New` on every scope and `Inherit` on workspaces and channels. Legacy is not a choice anymore, so no scope can be switched to it. Team organizations that have a single switch on the Slack page don't have the `Claude Tag version` setting at all.

*Related symptoms.*
- Group DMs go unanswered. Claude Tag doesn't answer group direct messages in a workspace still set to Legacy.
- One-to-one direct messages keep working. The Legacy setting doesn't affect them.
- The `Channel only` value of `How should Claude work in channels with guests` has no effect. That value applies only on scopes set to `New`, so the version has to be changed before it can take effect.